Amara leads quality assurance for an Android app that a community college uses for online seminars. After the team moved to a newer release of the meeting library, features that had worked began to break, and she needs a plan for the developers and her testers.

The Zoom plugin for Claude, a partner-built plugin in the GitHub repository anthropics/knowledge-work-plugins, calls this "Version drift breakage" in its Android troubleshooting guide for the Zoom Meeting SDK. The guide prescribes three actions:

- Rebuild against a pinned SDK version, that is, one fixed version.
- Revisit renamed interfaces in the API reference map.
- Re-test the breakout, raw data and advanced feature modules after the upgrade.

Amara can give the rebuild and the review of renamed interfaces to the developers. The third item becomes her test list: breakout, raw data and advanced features each get another pass after the upgrade.